**New to this: my `messages` list grows each turn, so won't cache diagnostics always say `messages_changed`?**

No, appending is the expected pattern and doesn't count. Cache diagnostics is the Claude API feature that compares your request with an earlier one, identified by `previous_message_id`, to explain prompt cache misses. It returns `messages_changed` when an entry that was already in `messages` has been altered, moved to another position or removed, as opposed to new entries landing at the end.

The label tells you something else useful: the model, the system prompt and the tools all matched the previous request. When you see `messages_changed`, you can leave those three alone and inspect how your code handles the earlier history.